`sandbox.credentials.envVars` is a Claude Code setting that denies or masks environment variables for sandboxed commands. Its value is an array of objects. Each object carries a `name`, which identifies the variable, and a `mode`, which is either `"deny"` or `"mask"`. An entry in `mask` mode may also carry optional mask fields such as `extract` or `injectHosts`. The setting is unset by default, so Claude Code protects no environment variables through it until entries are added.

```json
{
  "sandbox": {
    "credentials": {
      "envVars": [
        { "name": "NPM_TOKEN", "mode": "deny" }
      ]
    }
  }
}
```